**Files API uploads can't be edited**

The Files API, the file storage part of the Claude API, does not let you edit a file after uploading it. The content behind a file ID, the short identifier returned at upload, stays as it was uploaded. When the content changes, such as a revised employee handbook, the new version has to be uploaded as a new file, and that upload comes with a new file ID. Requests then need to be switched to the new ID to use the updated version.